Two `client.messages.create` calls in Ruby can be identical except for the model and still run at different thinking depths. If neither call states an effort, the one sent to Claude Opus 5 runs at `high`, while the one sent to Claude Opus 5.5, Claude Opus 5.6 or Claude Sonnet 5.6 runs at `medium`. Anyone comparing these models side by side through the Claude API can remove that difference by giving both requests the same explicit value for `output_config.effort`.